**Q: We attached the wrong workspace to one of our federation rules by mistake. How do I take just that workspace off using the Claude API?**

Use **DELETE** on a path that names both the rule and the workspace:

```
DELETE /v1/organizations/federation_rules/{federation_rule_id}/workspaces/{workspace_id}
```

Put the federation rule's ID in `{federation_rule_id}` and the ID of the workspace you want removed in `{workspace_id}`. This endpoint, called Remove Federation Rule Workspace, requires an OAuth access token with the `org:admin` scope. You get that token from `ant auth login --scope org:admin` or from a workload identity federation rule. It does not accept Admin API keys.